A computer science student wants to try a version of MySQL that supports extensions, but past installs have left him unsure whether anything was really working. The `vsql-install-server` skill in the VillageSQL Skills plugin is built to get a working VillageSQL server on the machine and prove that it works; VillageSQL is MySQL with extensions. The skill begins with choosing an install path from three options: installer, Docker or source. It then starts the server and connects to it. As proof, it loads a bundled extension and calls one of that extension's functions. By the end he has seen both the server and an extension in operation on his own computer.